Two data sharing policies bind a study only if applicable: the NIH Data Sharing Policy and the NIH Genomic Data Sharing Policy. Listed without that condition are the NIH Public Access Policy, the NIH Policy on the Dissemination of NIH-Funded Clinical Trial Information, the Food and Drug Administration Amendments Act of 2007 (FDAAA), the Clinical Trials Registration and Results Information Submission rule, and the NIH Data Sharing Policy and Implementation Guidance. Other relevant policies, for example NIH Institute or Center (IC)-specific data sharing or publication policy, also count. This compliance list appears at 10.1.11 of `FDA-Clinical-Protocol-Template.md` in Anthropic's clinical-trial-protocol skill.